**Q: If I'm trying to find a colleague who knows a topic, where does the Enterprise Search plugin look first?**

Questions such as "Who works on..." or "Who knows about..." are people queries in the source-management skill of Anthropic's Enterprise Search plugin, and chat ranks first for them. The full order, with the people each source identifies, is:

1. Chat: message authors and channel members
2. Task tracker: task assignees
3. Cloud storage: doc authors and collaborators
4. CRM: account owners and contacts
5. Email: email participants

Claude is told to use the order for weighting results, so email in fifth place is not skipped.